A hackathon team making a board-game rules assistant has one MacBook, one Linux laptop and one member who prefers compiling tools herself. They all want to reach the Claude API from a terminal before lunch.

Anthropic's `ant` CLI offers three ways to install, and each person can choose one. The curl install script runs on macOS, Linux and WSL (Windows Subsystem for Linux):

```bash
curl -fsSL https://platform.claude.com/install/ant.sh | sh
```

Homebrew is an option on macOS:

```bash
brew install anthropics/tap/ant
```

The third route builds from source with `go install` and requires Go 1.26.11 or later:

```bash
go install github.com/anthropics/anthropic-cli/v2/cmd/ant@latest
```

The MacBook owner can take Homebrew or the script, the Linux user takes the script, and the third teammate builds from source. Whichever route each one followed, the same check confirms that the installation worked:

```bash
ant --version
```